**Q: I've been using the claude-for-legal litigation plugin for a while, and I read the plain VERIFY tag as being about facts nobody has checked against the underlying record yet, not about legal authority. Do I have that correct?**

You do. In the `litigation-legal` plugin, this inline marker flags a factual assertion that has not yet been confirmed to source:

```
[VERIFY: specific fact]
```

Counsel verifies that fact before relying on it. Legal authority has its own marker, `[CITE: specific cite needed]`, and judgment calls carry `[SME VERIFY: specific judgment call]`. The plugin's README describes these markers as action items, and a draft or triage that still contains an unresolved `[VERIFY: ...]` is not final.